A high school teacher lets Claude organize lesson files on his desktop. Partway through, he notices it heading in a direction he didn't intend, and he also wonders whether it might wander into programs he never mentioned.

Computer use in Claude Cowork and Claude Code, which lets Claude point, click and navigate on screen, gives the user two controls here. The user can stop Claude at any point, so the teacher can halt the task as soon as he sees it going wrong. Anthropic also says Claude always requests permission before accessing new applications. If the work leads Claude toward an app it hasn't used yet, it asks him before going in, and he decides whether to allow it.